Tomasz maintains a small HTTP wrapper for a recipe-planning service and is adding a function that registers each customer with Anthropic. He has the JSON body ready and is unsure which headers to attach, or whether he has to opt in to a beta.

The call he needs is Create User Profile on the Claude API, `POST /v1/user_profiles` at `https://api.anthropic.com`, which registers an end customer and returns an ID for them. The reference curl example sends three headers:

```bash
-H 'Content-Type: application/json' \
-H 'anthropic-version: 2026-10-21' \
-H "Authorization: Bearer $ANTHROPIC_API_KEY"
```

The API key travels as a bearer token in `Authorization`. No beta header appears in the example. That choice affects the response: the `programs` field, the profile's standing in Anthropic programs, is present when the request sends no user-profiles beta header. Under `user-profiles-2026-09-04` and earlier beta headers, `trust_grants` is served instead.